The Zoom Team Chat API, which sends messages as an authenticated user, is the recommended choice for two use cases in the decision table of the `build-zoom-team-chat-app` skill. One is sending notifications from scripts or CI/CD, and the other is automating messages as a user. The skill belongs to the partner-built Zoom plugin in Anthropic's knowledge-work-plugins repository, and its table assigns interactive bot work to the Chatbot API.